**Somewhere else** moves the Claude Console's **Create key** dialog past an opening screen that offers other ways to connect. That screen may or may not come first. When it does, clicking **Somewhere else** leads to the part where you name the Developer API key, the secret your code uses to call the Claude API, and choose **Expires**, **Linked account** and **Scope**.